"All changes to Claude's settings should come from our Terraform configuration" is a goal that Claude Tag supports to a large degree, though not completely. A Claude Enterprise organization using the beta Claude Tag API can have claude.ai and Slack reject most edits by people, so that its scripts or Terraform become the main way settings change. A few manual changes survive as exceptions, for example editing the contents of a Claude Tag Bundle, which grants Claude access to things such as repositories. The setting to turn on is Claude Tag read-only mode.